An operations engineer built a deployment assistant on Claude Managed Agents and sees it stall just before running a command: the session sits idle with `stop_reason: requires_action`. The tool call has paused for approval, and the session is waiting for the client's decision. The event that delivers the decision is `user.tool_confirmation`, which either approves or denies the paused call.

Such a pause arises in two cases. One is `always_ask`. The other is `auto`, when the server reached no determination about the call. An application using `auto` therefore still needs a path for answering approval requests.

For the deployment assistant, that means showing the pending call to the engineer and sending their choice as a `user.tool_confirmation` event to `POST /v1/sessions/{id}/events`. The Python SDK method is `client.beta.sessions.events.send(session.id, events=[...])`.